A translation agency lets customers upload whole manuals, and an agent on the agency's self-hosted Claude Managed Agents server processes them. The finance lead asks how large and how long a single job could get.

The answer depends on dynamic workflows, a beta feature in which an agent writes a script that starts many agents. The server executes the script in the background as a workflow run. By default, one run can start 1,000 agents and can last about a day.

To limit the cost, the agency's client applications should set a session budget on each session whose agent has workflows. That includes any agent with multiagent type `multiagent_20261001`, unless its definition turns workflows off. A Managed Agents budget's amount is in cents, so "500" means $5. Running agents finish their current model request when the budget is reached, so some overrun is possible.